The Claude API skill that ships with Claude Code includes a command named `prompt-audit`. Run it inside Claude Code:

```text
/claude-api prompt-audit
```

It reads both the prompts and the request code in a project, then reports what was written for a different model. That makes it a one-command way to audit a project against the Claude model it uses now, or after a switch to another model.